Late on a Thursday, Amara is updating the website of the small theatre where she volunteers. She runs the build in VS Code's integrated terminal, the terminal built into the editor, and it stops with an error she doesn't understand.

With the Claude extension for VS Code, she can open the chat panel and type:

```
why did my build fail?
```

She can skip copying the error into the prompt. Since the change announced in the Claude changelog on December 13, 2026, the extension accepts questions about recent commands run in the integrated terminal and about their output, which covers the failed build she just ran. This works only where the feature is available; some setups lack it, including third-party providers or those with telemetry turned off.